**Core Maintainer privileges (MCP Contributor Ladder)**

Core Maintainers of the Model Context Protocol (MCP) hold these privileges under SEP-2148, the Final process proposal created on 2026-01-15:

- final approval on breaking changes and major spec revisions
- voting rights on SEPs (Specification Enhancement Proposals)
- approval of Maintainers
- governance voting rights, with an expectation of governance participation
- administrative rights to all MCP GitHub repositories
- a listing in `MAINTAINERS.md` as Core Maintainer